**Billing address on a Claude account: its role in tax**

The billing address on a Claude account determines how taxes are calculated on Claude purchases. It is meant to represent the primary place of business that receives the product. How the address gets set depends on the plan. On Pro, Max, self-serve Team plans and self-serve API accounts it follows the payment method, while sales-assisted Team plans, Enterprise plans and paid API contracts let the customer edit it directly.